**Q: How does the Python reference loop for custom tools in Claude Managed Agents survive a reconnect? Where does it get its state?**

From the session itself. The reference custom tool loop works out the state of each call from the session's own events, and that's what lets it reconnect after a dropped stream or pick up after a restart.

Two more properties come with it. Calls are answered side by side, and failed sends are retried. Its `send` helper wraps `sessions.events.send` on the beta sessions API, using this client:

```python
sessions = AsyncAnthropic(max_retries=10).beta.sessions
```

The helper raises on 401 and 403, and drops the event on other statuses below 500 apart from 408, 409 and 429. In the remaining cases it waits 10 seconds and tries again.